# Glossary of tool terms in Claude for Foundation Models

These terms belong to the beta Swift package that exposes Claude through Apple's Foundation Models framework on the OS 27 betas.

**Client-side tool.** A type of yours that conforms to `Tool`. It is handed to the session, and the framework executes it on the device when Claude calls it.

```swift
let session = LanguageModelSession(model: model, tools: [FindRestaurantsTool()])
```

**Server tool.** Web search, web fetch or code execution. Anthropic's infrastructure runs it within a single round trip, leaving the device nothing to call.

**`serverTools:`.** The argument that switches server tools on. It sits on `ClaudeLanguageModel` because Apple owns the session type. Conversations that need different sets therefore need separate `ClaudeLanguageModel` instances.

```swift
let model = ClaudeLanguageModel(
  name: .sonnet5,
  auth: auth,
  serverTools: [.webSearch(maxUses: 5), .codeExecution]
)
```

**`ClaudeServerToolActivity`.** A record of one server tool call. Its `content` describes the call; for a web search, that means the `query` and, after they arrive, the results.

**Empty text segment.** The placeholder that marks a server tool call inside a `Transcript.Response` entry.

**`claudeServerToolActivity(for:)`.** A method on a response entry, which you reach with `for case .response(let entry) in session.transcript`. Given a segment, it returns the activity for a server tool call and `nil` for anything else. Matching `if case .webSearch(let search) = activity.content` then exposes `search.query`. Use it to learn where in a response a call happened.

**`claudeServerToolActivities`.** A property of `session.transcript` that lists every server tool call in the conversation.

**Missing `outcome`.** The state of a per-segment activity whose result landed in a later response, which can happen when the model also called a client-side tool in that turn. Only `claudeServerToolActivities` joins such a call to its result.